A founder of a small bookkeeping app wants each client firm to pay for its own Claude usage, and she is about to promise that arrangement in a multi-year contract. She asks her engineer how settled the underlying mechanism is.

The mechanism she has in mind is Linked billing, part of Claude Platform OAuth, in which a linked customer comes with an OAuth access token that bills that customer. Claude Platform OAuth is a Beta Service. That means prerelease software, provided under her agreement with Anthropic, such as the Commercial Terms of Service, and under the Service Specific Terms. Endpoints, parameters and behavior can change while the beta lasts, and the service might not be suitable for production use. Her engineer should report exactly that status, and should expect that the integration code may need revising during the beta.